**Is `GOPRIVATE` always required for a Go module from an unlisted host? I'd rather not open another host in my allowlist.**

Not always. In a Claude Managed Agents (beta) sandbox with `limited` networking, check whether `proxy.golang.org` has already cached the version. If it has, only the checksum lookup fails, and you can skip both the `allowed_hosts` entry and `GOPRIVATE`. Have the agent run this instead:

```bash
go env -w GONOSUMDB=go.example.com
```

This turns off verification against `sum.golang.org` for that host, so use it only when you trust the host. If you end up setting both variables, for example because another module does need `GOPRIVATE`, every host in `GOPRIVATE` must also appear in `GONOSUMDB`.